Two people at a company have questions about the Claude API. One wants to test it for enterprise use and hopes for a trial; that request belongs with Anthropic sales, at claude.com/contact-sales. The other has a further question about how the API is priced. That second question goes by email to support@anthropic.com, Anthropic's contact for additional pricing questions.